**Adaptive thinking or a fixed thinking budget**

Developers on the Claude API can either let Claude choose when and how much to think or set a token budget themselves. The first option is `{"type": "adaptive"}`. The second, manual extended thinking, is `{"type": "enabled"}` with a `budget_tokens` value no lower than 1,024. In both cases the tokens spent thinking use up part of the `max_tokens` limit. Either object is passed in the `thinking` parameter. Models differ in which types they accept and in what they do when the parameter is left out.